**I overrode the model on one Slack channel and want it to follow the workspace again. Do I just omit `model` from my Claude Tag update?**

Omitting it changes nothing. In a `settings` object sent to the Claude Tag API (beta, Claude Enterprise only), a setting you leave out stays as it is. To drop the override, send `null`, which clears the setting so that the channel or workspace inherits it again:

```json
{"settings": {"model": null}}
```

For `instructions`, blank text also clears the setting. Two cases don't follow the general `null` rule: the reply mode (`reply_mode`) and a restricted pool each have rules of their own.